On Monday a sales manager finds that a scheduled pipeline summary ran without the CRM connector, which the team had used for months without ever touching its switch. The Friday before, an administrator tidying the configuration had added this line to the connector's entry:

```json
"defaultState": "off"
```

In Claude Desktop on 3P, `defaultState` on a `managedMcpServers` entry (one administrator-managed MCP server) decides whether the connector starts on or off, and unset means `on`. Adding `off` to a connector that is already in use turns it off for all users who have not switched it on themselves, and that includes scheduled tasks. The manager can turn the connector on again, because the setting is a starting point that each user can change. One exception applies: `defaultState` has no effect on a plugin's server that matches the entry.